**Questions and answers about CorralData in the Claude marketplace**

*What kind of product is CorralData?*
Its Claude marketplace listing calls it an AI analytics platform and says that it is HIPAA-compliant, a reference to the United States health information privacy law.

*What data does CorralData bring together?*
According to the listing, 600+ data sources are unified into "a single source of truth." They include billing systems, ad platforms, POS (point of sale), CRMs (customer relationship management systems) and EMRs (electronic medical record systems).

*Which connector tools are for exploring tables and schemas?*
A schema is the organization of tables in a database, and `list_schemas` is named for it. Tables are covered by `search_tables`, `list_tables`, `describe_table` and `describe_tables`. Two more tools, `get_column_values` and `get_relationships`, complete this group of seven.

*Which tools concern SQL and queries?*
SQL is the language used to query databases, and two tools carry it in their names: `execute_sql` and `lint_sql`. The other two in the group are `validate_widget_query` and `get_query_context`.

*What does the CorralData connector offer for boards?*
Claude gets five board tools. `list_boards` and `get_board` are named for retrieval, while `create_board`, `update_board` and `duplicate_board` are named for making or changing boards.

*Are there tools for filters?*
Yes, three board filter tools are included: `create_board_filter`, `get_board_filter` and `list_board_filters`.